**Two things about retrying a refused Claude turn elsewhere: is the half-finished block passed along, and am I allowed to tweak the request?**

The unfinished block goes nowhere. In a Resumable Messages retry on another model (Claude API beta, header `resumption-2026-10-08`), that model never sees the incomplete block, whether it takes over the turn or starts again. Remove the fragment from whatever you show users.

As for edits, you have the same latitude as in a fallback credit retry. Apart from `resumption`, which carries your token, the request can change fields classed as "Can change" for such a retry, and it can drop fields classed as "Can be removed, not added". That second group works in one direction only: removal is allowed and addition is not.